Copying a requirements line from a sibling project, a developer at a crop forecasting firm adds `anthropic[vertex]` to a new Python report writer. A colleague points out that the new project is meant to use the Google Cloud offering that Anthropic runs, while the sibling uses the one that Google runs.

Claude Models on Google Cloud comes in two forms, and the Anthropic Python SDK has a separate extra for each. Who manages the offering decides the install command:

```bash
# Claude Models on Google Cloud (Anthropic managed)
pip install "anthropic[google_cloud]"

# Claude Models on Google Cloud (Google managed)
pip install "anthropic[vertex]"
```

The report writer therefore takes `google_cloud`, spelled with an underscore, and the sibling project keeps `vertex`.